**Q: I'm running the Messages API flavor of the Claude Commerce Agents shopping agent. Where do I tell it which provider to talk to, and what do I hand it?**

Pass a client object through `client=` on the agent. The Messages API runtimes in anthropics/commerce-agents use the Anthropic API by default, and the client you supply selects any other platform:

| Platform | Value for `client=` |
|---|---|
| GCP Vertex AI | `AsyncAnthropicVertex` |
| AWS Bedrock | `AsyncAnthropicBedrockMantle` or `AsyncAnthropicBedrock` |
| Microsoft Foundry | `AsyncAnthropicFoundry` |
| In-house gateway | `AsyncAnthropic(base_url=..., auth_token=...)` |

The merchant role works the same way, with `MerchantAgent` substituting for the shopping name. Model id grammar differs by platform, so confirm the ids in your config against the new platform's catalog when you swap the client.